A contractor setting up the same store assistant for two clients, one on Google's cloud and one on Microsoft's, wants to know which model names she can copy unchanged. According to the deployment guide in Anthropic's commerce-agents repository, `claude-sonnet-5-5` and `claude-opus-5-5` are written the same on GCP Vertex AI and Microsoft Foundry. The `memory_model` id differs. Vertex writes dated snapshots with `@`, so the default `claude-haiku-4-5-20251001` becomes `claude-haiku-4-5@20251001`. Foundry takes the name of a deployment in your resource, and the default names match the dateless first-party ids, which gives `claude-haiku-4-5`; a deployment named otherwise needs its own name. Managed Agents takes first-party ids. She confirms each value against the platform's catalog.